**SDK only, no definition files: how do I put a Claude Managed Agents agent on a schedule from Python?**

Create the agent and environment first. Once their IDs exist, call `deployments.create()` with `schedule`, `initial_events` and `async_tools`, as a one-time setup step.

Deployments are newer than the rest of Managed Agents, so your installed version may not expose them. Check before writing the call:

```python
hasattr(client.beta, "deployments")
```

The CLI equivalent is `ant beta:deployments --help`. If support is missing, send raw HTTP to `POST /v1/deployments` with the `managed-agents-2026-04-01` beta header, and leave an upgrade note marking which parts simplify to SDK calls later.